Yuki's overnight report loops through a hotel group's subsidiaries and fetches a plugin record from each. This morning two rows failed, one with a 400 and one with a 404. Her key has the `read:org_audit` scope and was created for all of the parent's linked organizations.

The report calls Get Plugin in the Claude Plugins API, `GET /v1/organizations/plugins/{plugin_id}`, passing each subsidiary in the `organization_id` query parameter. The two codes point to different problems with that parameter:

- **400:** the value is neither a UUID nor an `org_`-prefixed ID. Someone had typed a hotel's name into that row.
- **404:** the organization is not a child of the key's parent, or the Plugins API is not available there.

For the 404 row, Yuki checks the parent link, then availability: the Plugins API covers Claude Enterprise organizations only, and not those with HIPAA readiness enabled.